Teams that deploy self-hosted Claude Managed Agents to Kubernetes with Argo CD or a comparable tool have a change to push through it before upgrading from 0.17.0 or earlier. Those releases are able to remove files that a session hasn't finished with, and the safeguard must take effect on the old release. It also has to stay in place after an agent was paused, until that agent's sessions run once more. The safeguard is setting `dispatcher.retentionDays` to `0`.